A Word document designed for mobile use is one format in which Claude can deliver a travel itinerary. The user can ask for it to contain day-by-day timing, addresses, alternatives for when places are full, daily budget estimates and neighborhood context. Small thumbnail photos, for example at 160x120px, can be requested at key locations, each paired with a clickable link to a photo gallery for previewing places and browsing full image sets.